An analyst in a spreadsheet-cleanup tool realizes the wrong workbook was uploaded and hits Escape. The developer, working in TypeScript, needs that keypress to halt the agent on the server.

With Claude Managed Agents, halting is done by sending the session an event of type `user.interrupt` through the TypeScript SDK:

```ts
await client.beta.sessions.events.send(sessionId, {
  events: [{ type: 'user.interrupt' }],
});
```

The session ID is the first argument, and the `events` array holds one object with only a `type`. The event goes ahead of any queued user messages, the agent stops mid-task, and the session becomes `idle`. If the session is paused at its budget, the call is accepted but ignored. In a multiagent session, omitting `session_thread_id` interrupts every non-archived thread, including the primary; passing `session_thread_id` stops a single thread.